**Safety Cases API: a 400 error on every request**

A 400 error that comes back on every Safety Cases API request points to two setup items, and both need checking. The first is the Compliance API, which has to be turned on. The second is the `anthropic-version` header, which each request has to send. Confirming only one of them isn't enough, so verify the Compliance API setting and then inspect the headers your client sends.